**Claude Fable 5.2 in Claude Code**

Claude Fable 5.2 is a model that Claude Code, Anthropic's agentic coding tool, added in version 2.1.321. Its model ID is `claude-fable-5-2`, and that release made it the default Fable model. It has a 1M context window and is priced at $8/$40 per Mtok (million tokens). Cache reads on Fable 5.2 cost $0.20/Mtok. That cache read price belongs to this model, since the price of a cache read differs from one model to another.